Rui builds a C# service for a logistics firm. His colleagues upload shipment figures and ask Claude for totals and averages, and Rui has been writing his own small runner so that calculations are actually run instead of estimated in prose. He wants to replace it with a tool that the API offers, and he wants the newest revision that his team agreed on.

The fit is the code execution tool in the revision named `code_execution_20260120`. The Anthropic C# SDK, published as the package `Anthropic`, added support for this tool in version 12.30.0, released on 2026-06-18. Rui's project is pinned to 12.27.0, which predates that release, so he moves the dependency to 12.30.0 or later. An earlier tool revision, `code-execution-2025-08-26`, had been supported since version 12.0.0 (2025-12-10), so he checks that his code names the 20260120 revision.